**How many helpers a spawn call creates, and what each is told**

The number of helpers equals the number of per-helper strings that the lead agent sends. Three entries in `per_subagent_instructions` produce three helpers; a missing or empty list still produces one, because the Python code falls back to `[""]`. Every helper begins with the shared `base_instruction` text (`base`), a blank line, and its own entry (`suffix`), built as `f"{base}\n\n{suffix}".strip()` and passed as the first user turn. This logic belongs to the handler for `create_subagents`, the custom spawn tool in the Claude Cookbook's async subagents pattern on the Anthropic Python SDK.